Omar, a freelance security consultant, has a scan report that flags a possible database injection in a client's search endpoint. Before he raises it, he wants to check that the finding holds up and to have a fix to propose.

Both steps fall under the Scan Triage skill of the NightVision plugin, listed in the Claude plugin marketplace. For validation, Scan Triage constructs curl commands, which Omar can use to check a finding. For the fix, it suggests remediations. The listing names SQL injection, XSS and SSRF as examples of the issues covered and adds "and more", so those three are not the full set.

The skill works on scan results from the ZAP and Nuclei engines in SARIF or CSV format. Omar invokes it with `/scan-triage` once the NightVision CLI is installed and authenticated with his API token.